**Q: Package mirror plus Claude Science code running directly on Windows: supported?**

Yes, within limits. A package mirror is your organization's own source for installing packages. Code that Claude Science runs directly on Windows can use one when all of these hold:

- The Claude desktop app is version 19.39161 or later.
- It is a Python mirror.
- The mirror needs no login.

Conda packages don't work yet when code runs directly on Windows. The virtual machine on your own computer differs on these points: there Claude can install both Python and conda packages from your organization's mirror, except in HIPAA organizations, where it doesn't use the mirror in the virtual machine.